**Core `shared` keys for math in `lesson.json`**

`shared` is where Anthropic's `k12-lesson-plan-creation` skill registers math content when writing `lesson.json`. `shared.subject` is `"Mathematics"`. `shared.smps` holds the lesson's 2–3 SMPs, named verbatim. `shared.standard_code` and `shared.standard_text` hold the CCSS-M standard, also verbatim. `shared.anchor_task` has two facets, a launch script with a facilitation note for the teacher and a second-person task for the student:

```
{teacher: <launch script + facilitation note>, student: <the task as
the student reads it, second person>}
```